A supply planner's company runs one Infor product at headquarters and another at a newly acquired site, and she wonders whether one connection serves both. In the Claude for Manufacturing plugin it does not.

Infor M3 is a supported connector, rated Tier 1 in the plugin's known-systems registry of access tiers. It uses the company's own M3 MCP (Model Context Protocol) server, one per M3 tenant. The plugin only reads from it, even though the server exposes writes. If an Infor M3 tool call returns an error, the known-systems reference tells Claude to inform the user and fall back to a file export.

Infor CloudSuite/LN is not covered by the M3 connector. The registry rates it Tier 3, reached by REST APIs through Infor ION, so a site on CloudSuite or LN is a `custom-connector` engagement.